**The Speakers tag of the Zoom Events API**

Speakers is a five-operation tag in the Zoom Events API, as inventoried by the partner-built Zoom plugin for Claude. On the collection path, GET lists an event's speakers and POST creates a speaker. On the path that adds a `{speakerId}`, GET fetches that speaker, PATCH updates the speaker and DELETE deletes the speaker.

```
GET    /zoom_events/events/{eventId}/speakers              getSpeakers
POST   /zoom_events/events/{eventId}/speakers              createSpeaker
GET    /zoom_events/events/{eventId}/speakers/{speakerId}  getSpeaker
PATCH  /zoom_events/events/{eventId}/speakers/{speakerId}  updateSpeaker
DELETE /zoom_events/events/{eventId}/speakers/{speakerId}  deleteSpeaker
```